**Spelling and fallback value of `content_scan.reason` codes**

`content_scan.reason` codes for `warn` and `fail` plugin scans use underscores in the Claude Enterprise Plugins API, as in `credential_exposure`. One exception applies: a request that sends the `ce-plugins-2026-09-01` beta receives these values with hyphens in place of the underscores, so that code reads `credential-exposure`. The set includes a catch-all, `other`, which is returned for any concern that the named codes do not cover, including a concern newer than the documented list.